Before downloading a file that the assistant generated with a tool in a Claude chat, you need the file's id. The Compliance API supplies it with the chat's messages. Call `GET /v1/compliance/apps/chats/{claude_chat_id}/messages`, look inside the `generated_files` array of an entry in `chat_messages`, and read the `id`. The `claude_gen_file_id` path parameter of the generated-file download endpoint takes this value, found at `chat_messages[].generated_files[].id`.